**Events tab (`e`) of the MCP Inspector TUI**

The Events tab in the MCP Inspector's terminal interface lists a server's event types, subscribes by poll or push, and shows each subscription's status and occurrence log. It appears for connected servers that offer the Events extension. Because that extension exists only on the 2026-07-28 protocol and later, the tab needs a modern-era connection, set on the server's entry:

```
protocolEra: "modern"
```